The migration report for a hotel concierge bot looked clean: a few hundred multi-turn test conversations were submitted to Claude Sonnet 5.6 as one batch, and none returned an error. On launch morning, live guests triggered 400 errors reading "bound to a different conversation."

The batch masked the problem. Claude Sonnet 5.6 runs a prefix check when a `thinking` block is sent back, confirming that the system prompt, tools and earlier messages before it have not changed. An ordinary Messages API request that fails the check returns a 400 error by default. A failing batch item returns no error by default, and the API can drop its failing thinking blocks, so the test appears to pass.

To find edits to earlier turns, the developer reruns the conversations on Claude Sonnet 5.6 as regular requests outside a batch, then replaces each edit so that the conversations only ever grow at the end.